`check-gateway.yaml` is an example name for the settings file that `cma-server check-gateway`, the MCP gateway test in self-hosted Claude Managed Agents, needs for itself. Copy in only the server's `mcp` and `agent_identity` sections, plus `limits.mcp_call_timeout` if the server sets it. Then point `key_file` at the signing key on the machine running the command:

```yaml
key_file: ./agent-identity/signing-key.pem
```

If the directory was moved into `compose`, the path is `./compose/agent-identity/signing-key.pem`.